If API credits don't appear in your claude.ai settings at all, you aren't being shown as eligible, and support is the place to go when you think that's a mistake. If you did link a Claude Console organization to your Claude Max, Ultra, or Team plan and want to know how much you have and when it expires, look at `platform.claude.com/spending/billing`. The section there is called **Promotional credits**.